# A lookup-only connector tool that still asks for approval

Tomasz built an in-house connector so that warehouse staff can look up stock levels from Claude Cowork. The tool only reads data, yet colleagues cannot approve it for all tasks. His company has a Team plan with Chat and Cowork as separate options.

The cause lies in how **Allow "Always allow" for connector tools** treats tools. This setting, off by default on Team and Enterprise plans, controls whether members can skip per-task approval for connector tools that can make changes. Read-only tools are exempt only when the connector annotates them as read-only. Most custom connectors don't annotate their tools, so every tool on those connectors is gated, including ones that never write anything.

Tomasz can annotate the lookup tool as read-only in his connector so that it becomes exempt. Alternatively, an owner can turn the setting on in **Organization settings > Capabilities**.